For users who want priority when Claude's traffic is high, the qualifying plans are Max, Ultra, Team and Enterprise, which leaves out Free and Pro. A Pro subscriber does have usage credits, as do subscribers on Max, Ultra and Team. On Enterprise, usage credits are listed as not applicable, and Free has neither usage credits nor priority access at high traffic times.